**`/clear`, `/reset`, and `/new` and running cost totals (Claude Agent SDK)**

`/clear`, `/reset`, and `/new` each restart the running totals in a Claude Agent SDK `query()` call that uses streaming input mode, where one call carries multiple user turns and each turn emits a result message. The totals affected are `total_cost_usd` and `modelUsage` (`model_usage` in Python). Nothing else inside the call resets them. The result of the `/clear` turn itself covers only what has run since the reset and has a new `session_id`, and all later results continue counting from that reset.